Four questions are asked of a mounted component or feature in Anthropic's Verifiable React workshop sample (anthropics/cwc-workshops). Whether props match the Zod schema is answered by `schema`. Whether the unit's declared predicates hold is answered by `invariants`. The presence of self-identifying `data-verify-*` attributes falls to `dom-contract`, and named buttons, labeled inputs and image alt text fall to `a11y`. These are the sample's pluggable verifiers, which return structured `Check`s, stay independent of components and are kept in `src/verify/verifiers/`.